**Briefing: the Microsoft Clarity plugin in the Claude marketplace**

Microsoft Clarity has a plugin page in the Claude marketplace, at claude.com/marketplace/plugins/microsoft-clarity. The tagline under the plugin's name is "MCP Server for Microsoft Clarity", and the page carries an "Add to Claude" link that opens in a new tab.

The listing explains the plugin's purpose in one sentence: "This extension enables integration between AI systems and Microsoft Clarity, providing access to project analytics, documentation, and session recordings." The sentence speaks of AI systems in general and does not single out a particular Claude model. It names three kinds of material that become reachable through the integration, namely analytics for a project, documentation, and recordings of sessions.

Under the heading "Tools", the listing names three items, in this order:

1. `list-session-recordings`
2. `query-documentation-data`
3. `query-analytics-data`

All three names are lowercase words joined by hyphens, and each opens with a verb. One begins with `list` and concerns session recordings. The other two begin with `query` and end in `data`, one referring to documentation and the other to analytics. The three tool names therefore echo the three kinds of access that the listing's description promises.